**From `incomplete_content` to `content`: a block's path**

`incomplete_content` shows a block only while it is unfinished. In Resumable Messages, the Claude API beta, a `text` block cut at `max_tokens` might appear there as:

```json
{ "type": "incomplete_text", "text": "An ind", "citations": null }
```

Once a later request completes the block, it is delivered in `content` carrying its output from every request of the turn, "An ind" included. The client uses that block as is and never concatenates two parts.